**At which points does Anthropic review a Linked billing app owned by an invoiced organization?**

At neither of the two points where a review would otherwise come up. Publishing isn't reviewed, so the app is live as soon as it's published. Later changes to the live app aren't reviewed either: they save on **Save changes**, or on a logo upload or removal, with nothing further.

This holds for invoiced billing, where Anthropic invoices the organization for its API usage and the organization doesn't buy prepaid credits. Apps from other organizations are reviewed at publication, and sending a live app's change to review limits new connections to test users until it's approved. Linked billing is a Claude Platform OAuth feature in beta.